Every Monday, a neuroscience postdoc named Ilse repeats the same chores. She retypes her project background into a new chat, skims journal alerts by hand, and wonders whether the latest model release is worth her attention.

In AI Fluency for Scientists (beta) on Claude Academy, learners build three things that match those chores:

- A workspace where Claude already knows their research, so they stop explaining it.
- An agent that finds the new papers in their field and reports to them every week.
- A five-task benchmark, meaning a fixed test with answers decided in advance, that shows whether a new model is better at their work.

Ilse would use the workspace in place of retyping, the agent for her literature skim, and the benchmark when a model is released.